### `Gateway refused the request`: notes for gateway administrators

`Gateway refused the request` is the error Claude Code shows a user signed in through a Claude apps gateway when a request returns a 403. An administrator investigating it has two origins to consider. The first is an access control rule on the gateway, which returns a 403 that the audit log records together with its reason. The second is an authorization denial from the upstream behind the gateway, which the gateway passes through. The `API Error:` tail of the user's message carries the refusal that the gateway returned.